**I'm building a cost model for prompt caching. How does the Claude API divide up a prompt that has both 1-hour and 5-minute breakpoints?**

When a request mixes TTLs (cache lifetimes), the Claude API determines three billing positions, each expressed as a token count:

- `A` is the token count at the last cache hit in the prompt. With no hits, it is 0.
- `B` is the token count at the last 1-hour `cache_control` block after `A`. If no such block exists, `B` equals `A`.
- `C` is the token count at the last `cache_control` block.

These positions mark where cache reads, 1-hour cache writes and 5-minute cache writes end, in that order. Whatever follows `C` is the rest of the prompt.